**Q: We return `sshConfigs` from our bootstrap server for Claude Desktop on 3P, and the shared SSH connections don't apply until users approve them. A colleague who uses MDM never sees this. Why the difference?**

`sshConfigs`, the list of SSH connections offered in Code's environment menu, is a consent-required key. A value that a bootstrap server delivers applies only after the user approves it, unless machine-scoped device management set that server's address. The `trustBootstrapDelivery` key overrides that default.

Your colleague's route skips the step: a value set in an MDM profile, the local configuration file or the Enterprise Admin Console needs no approval. Setting the bootstrap server's address through machine-scoped device management also removes it.